`TelemetryDestinations.New` and `TelemetryDestinations.Update`, reached through `client.Beta.Organization`, are beta methods in the Anthropic Go SDK. `New` creates a telemetry destination with POST /v1/organizations/telemetry_destinations. `Update` takes a `destinationID` string and changes that destination with POST /v1/organizations/telemetry_destinations/{destination_id}. The two share a return type, `*anthropic.BetaTelemetryDestination`. Below, `client` is the SDK client and `ctx` is a `context.Context`:

```go
var newParams anthropic.BetaOrganizationTelemetryDestinationNewParams
created, err := client.Beta.Organization.TelemetryDestinations.New(ctx, newParams)

var updateParams anthropic.BetaOrganizationTelemetryDestinationUpdateParams
updated, err := client.Beta.Organization.TelemetryDestinations.Update(ctx, destinationID, updateParams)
```